The `status` field of a `tool_result` block tells Claude where a call stands in Anthropic's example loop for async tools (tools that run in the background) on the Messages API. The example uses `"running"` once background work has started. It uses `"failed"` in two cases: the tool input is invalid, or the work raised an error. A final result that succeeded leaves the field out altogether.

```python
{
    "type": "tool_result",
    "tool_use_id": tool_use_id,
    "content": f"Started the tests of {package}. They are still running.",
    "status": "running",
}
```